**New to agents here. Is there a way to let Claude Opus 5.6 know how many tokens it has for an entire multi-step job?**

The feature you want is a task budget. It informs the model of the number of tokens available for a full agentic loop. Task budgets are in beta, so the request has to carry the `task-budgets-2026-03-13` beta header.

Trying task budgets is one of the recommended tuning changes for applications that migrate to Claude Opus 5.6 from Claude Opus 4.8, Claude Opus 4.7, Claude Opus 4.6, Claude Opus 4.5, or Claude Opus 4.1. If your agent started on one of those models, test a budget as part of the move.